**Do I have to supply the advisor's missing result myself?**

*Newbie here. The Claude response ended with `stop_reason: "pause_turn"`, and there's a `server_tool_use` block named `advisor` with nothing answering it. Should I write a `tool_result`?*

No `tool_result` is needed, and no user message either. The advisor call is pending. Append the assistant message with its content unchanged, `server_tool_use` block included, and resend with the same advisor tool and the `advisor-tool-2026-03-01` beta header. The API runs the pending call and continues the turn. A resumed turn may pause again, so loop. In Python:

```python
while response.stop_reason == "pause_turn":
    messages.append({"role": "assistant", "content": response.content})
    response = client.beta.messages.create(
        model="claude-sonnet-5",
        max_tokens=16000,
        betas=["advisor-tool-2026-03-01"],
        tools=tools,
        messages=messages,
    )
```

Requests that enable Resumable Messages (beta) continue with a resumption token.